No request gets through on Claude Platform on AWS, and each response carries the words `"Outbound web identity federation is disabled for your account"`. The message refers to the AWS account, and the remedy works at that level too: a single command, executed once for each AWS account that has the problem. That command is:

```bash
aws iam enable-outbound-web-identity-federation
```